**Q: A server was removed from the MCP Registry, yet I can still fetch its metadata through the API. Bug?**

That is the intended behavior. Removal from the official Model Context Protocol (MCP) Registry means the server's `status` is set to `"deleted"`, while its metadata stays accessible via the MCP Registry API. Aggregators that index the registry's servers may then drop the server from their indexes. If you maintain such an index, the `status` value is how you recognize a removed server, since the record does not normally vanish. The exception is extreme cases, for example when the metadata itself is unlawful, where the registry may overwrite or erase the server's metadata.